"Can my script count on reaching the tide service?" asks a volunteer building a race-briefing helper for a sailing club whose officers work in claude.ai. The helper is a set of instructions plus a script that looks up tide times online.

On claude.ai, this bundle is a custom Agent Skill, a folder with a `SKILL.md` file and optional resources that Claude uses when relevant. Its network access is not fixed there. User or admin settings decide whether a Skill gets full access, partial access or none, so the volunteer cannot assume the lookup will succeed.

He checks which settings apply to the officers, using the support article "Create and edit files with Claude," and writes the instructions to ask for tide times when the lookup fails. Fetching from external URLs also carries risk, because the returned content might contain malicious instructions.